**Q: Claude Code sometimes truncates instruction files that are too long. Which files exactly are subject to that?**

The per-file size limit, past which Claude receives only the start of a file, applies to files that load on demand. Three groups fall under it:

- `CLAUDE.md` and `CLAUDE.local.md` files located in a subdirectory of the directory where you started Claude Code, along with any files they import using `@path`
- Rules files inside a subdirectory's `.claude/rules/`
- Path-scoped rules, which load when Claude works with matching files, in either your project's `.claude/rules/` or `~/.claude/rules/`

Versions before v2.1.309 didn't apply the limit to on-demand files.